Errors that list a `toolu_` ID point at client tools, the ones your code runs, and the Claude API raises this one earlier than the unresolved server tool error in a mixed server and client turn:

```text
`tool_use` ids were found without `tool_result` blocks immediately after: toolu_01PjgRJLbXrXEMZwDNYLnBqk. Each `tool_use` block must have a corresponding `tool_result` block in the next message.
```

Three follow-up messages trigger it: one with content before the results, one that answers only some client `tool_use` IDs, and one with no `tool_result` blocks.